**What does a request inside a Ruby Message Batch look like?**

*I call Claude one message at a time today. For bulk work I've heard the API takes a whole list of jobs. Is the request format completely different in the Ruby SDK?*

It's mostly the format you already know. A Message Batch, the Claude API's way to submit many requests together, is created with `client.messages.batches.create`. Its `requests:` array holds one hash per job. Each hash has a `custom_id`, which is your own label for the job, and a `params` hash with ordinary message parameters such as `model`, `max_tokens` and `messages`:

```ruby
batch = client.messages.batches.create(
  requests: [{
    custom_id: "review-17",
    params: {
      model: :"claude-opus-5-6",
      max_tokens: 16000,
      messages: [{ role: "user", content: "Summarize this product review" }]
    }
  }]
)
```

One difference to note: `params` takes hashes, not `BaseTool` or `BaseModel` classes.